**Q: My understanding is that subagents in a Claude Managed Agents team just inherit the coordinator's model and tools. So the whole team has to run on one model, right?**

No. In the Managed Agents beta, every specialist listed in a coordinator's `multiagent` roster is a complete agent, created separately with `client.beta.agents.create` in the Python SDK. It carries its own model, its own system prompt and its own toolset, which means you can mix model tiers by role.

The Claude Cookbook's sales-proposal example happens to give all three specialists one model (`claude-opus-5` by default), yet their prompts and tool settings differ. Its researcher, for instance, is created with this toolset:

```python
tools = [{
    "type": "agent_toolset_20260401",
    "configs": [{"name": "web_search"}, {"name": "web_fetch"}],
}]
```

To put a role on a different tier, pass a different `model` value when creating that specialist.